Anthropic's SDKs for the Claude API send each request with the API version that was current when the installed SDK's major version was released. For a project that uses an SDK, the way to switch to API version `2026-10-21` is therefore a package upgrade. Each language has a first SDK version that uses `2026-10-21`, such as 2.0.0 of the Python `anthropic` package or 13.0.0 of the C# `Anthropic` package, and the project upgrades to that version for its language.